To make Claude stop in the middle of a tool call, take the user through OAuth sign-in, and then repeat the call, an MCP server has to fail the HTTP request rather than the tool. An `isError: true` result inside a `200` won't do it, and the MCP SDK wraps whatever a tool handler returns in a `200`. With lazy authentication, where a Claude connector's public tools work before sign-in, the refusal therefore comes from the HTTP handler before the SDK runs. The response that triggers pause, OAuth, and retry is a transport-level `401` with a `WWW-Authenticate` header.